Olga has barely touched her Max plan's allowance this week. She tries to speed up Claude Code for a quick round of layout tweaks and is surprised to be told about credits when so much of her plan is left.

She ran `/fast`, which toggles fast mode, a higher-priced setting that makes supported models respond sooner. On Pro, Max, Ultra, Team and Enterprise plans, fast mode requires usage credits to be turned on. Usage credits allow billing beyond the usage a plan includes, and until they're on, `/fast` reports "Fast mode requires usage credits".

Her unused allowance doesn't change this. Fast mode draws directly from usage credits even when usage remains on the plan. Once Olga turns credits on, which she can start by running `/usage-credits`, her fast mode work is charged to those credits and not to the included usage.